**Q: I've seen both 3265 and 3623 from the Zoom Meeting SDK for Web. My guess is that they're the same token failure and I can handle them together. Correct?**

Yes. The error-code reference in the Zoom plugin for Claude, found in Anthropic's knowledge-work-plugins repository, names `3265` TOKEN_ERROR and `3623` TOKEN_ERROR_ALT, and it treats the second as an alternate of the first. Token validation failed, so check the format and expiry of your ZAK or OBF token, the two token types passed in the `zak` or `obfToken` join parameter.

Keep `3713` NO_PERMISSION separate. It sits in the same authentication group but means insufficient permissions, and the listed fix is to verify account permissions and scopes.